Lesson preparation is one of two new teaching skills that Anthropic announced for Claude for Teachers on August 28, 2026, for back-to-school; the other is Check for understanding. Both were co-developed with Learning Commons. With Lesson preparation, Claude helps a teacher plan for the key moments of an upcoming lesson.